**Can't I just tell Claude in my API prompt to send the email and update the customer record?**

A prompt alone won't make either thing happen. Claude can write out what the email should say or describe the change to the record, but performing an action with side effects takes a tool. Sending an email, writing a file and updating a record all belong to this category. With tool use in the Claude API, you can define a tool for the action by supplying its schema. When Claude calls it, the response carries a `tool_use` block with the tool name and arguments. Your application then does the actual sending or updating and reports the outcome in a `tool_result` block.